A bicycle parts distributor's reverse proxy logs HTTP headers, while the screening application behind it logs fields from the JSON body. To trace one call from Anthropic through both logs, the developer is about to have the proxy inject a home-made trace ID.

Inference hooks requests already carry a shared identifier. The feature, limited to Claude Enterprise organizations, has Anthropic send a signed `POST` to the organization's AI security server for each governed request. The `webhook-id` header on that call is unique for each delivery and equals the `request_id` field in the body. Logging `webhook-id` at the proxy and `request_id` in the application puts the same value in both places. In Python, with `body` holding the raw request bytes:

```python
delivery_id = self.headers.get("webhook-id")
frame = json.loads(body)
# delivery_id equals frame["request_id"]
```

Anthropic's retry after a failed connection attempt reuses the `webhook-id`.